**Our homepage is on `example.com` and the OAuth callback is on `example.net`. Can we publish a Linked billing app like that?**

Yes, if your organization has already proven domains that cover both. Normally, publishing a Linked billing app (Claude Platform OAuth, in beta) requires each redirect URI to be on the homepage's domain or a subdomain of it. When domains that your organization has already proven cover the homepage and every redirect URI that isn't local, publishing skips the **Prove your domain** step. The redirect URIs then don't have to be on the homepage's domain. Local means `localhost`, `127.0.0.1`, or `[::1]`, and those URIs are exempt anyway. A proven domain covers its subdomains, so a proven `example.net` would also cover a callback on `auth.example.net`.